**Alternatives to retrying when thread compaction yields nothing**

Retries keep returning a `null` summary on my Claude message thread (beta `compact_20260112` edit). What else can I do? I'd also like to steer the summary.

*Answer:* Two options remain. You can send the full conversation without `thread`; that request accepts `instructions`, which the thread form of the edit doesn't allow. Or you can write your own summary and start a thread from it. Avoid the second while an async tool call is running (latest `tool_result` has `status: "running"`): that thread wouldn't contain the call, so its later results would have nothing to answer. If a call is running and `stop_reason` is `"refusal"`, send the full conversation without `thread`.